Release managers often ask how an automated watcher can tell that a deploy is under way. The fictional example policy in anthropics/oncall-kit, `examples/run1-webshop/ONCALL.md`, takes the answer from the release bot, which posts a start and a finish per service in `#releases`. That feed is the `deploys` binding.

A deploy window is open between a start and its finish. When a start appears with no finish, the window is open for 30 min after the start in the example, and the policy says to assume the deploy is stuck, which is its own incident. The definition matters because the example's paging table relaxes the checkout error rate rule inside a posted deploy window, switching to log and watch, though it still pages above 5% or past 15 minutes.